Halfway through an analysis on her lab's server, pharmacology postdoc Yuki asks Claude to use her browser, and it can't. She disconnects the server, tries again in the same chat, and gets the same result.

The cause is how the chat was set up. Her Claude Science chat had just one machine, and it was connected with remote control, the method that links a server, lab machine, or cluster over HTTPS with one command. Claude can't use Claude in Chrome in a chat whose only machine is connected that way. The restriction remains even after the machine is disconnected, which is why her second attempt failed.

To use Claude in Chrome, Yuki starts a separate chat. The server analysis stays in one chat, and the browser work happens in the other.